`workflows.predefined_agents` lists agents that a dynamic workflow can use in Claude Managed Agents (beta), and being on that list shapes a run thread's `agent` field. A listed agent shows up as its snapshot, just as a roster agent does on a delegated thread, leaving `workflow_run_id` as the sole difference between them. An agent defined by the workflow itself looks different. It has `type: "inline"`, carries the `name`, `description` and `system` the workflow supplied, reports what it runs with in its remaining fields, and lacks `id`, `version` and `multiagent`.